**Q: A teammate already registered our gateway in Claude Tag. If I enter the same address again, will it error out or overwrite their check result?**

Neither. When you enter a gateway address that is already registered in your organization, the console runs the connection check again, unless you skip it, and leaves the stored result unchanged. It then moves on to the bundle step. Re-entering the address is therefore not a way to update the saved result.

That extra run does count toward the check limit: the console refuses a connection check that runs many times in quick succession and says how long to wait. Skip the check if you don't need it.